A browser request carries no proof of who sent it, unlike Slack and WhatsApp webhooks, which are all signed. The Chat SDK × Claude Managed Agents quickstart therefore resolves identity in one function that covers four routes. For `/api/chat`, the Chat SDK web adapter invokes it on every POST. For `/api/activity`, `/api/sessions` and `/api/history`, `src/app.ts` runs it by way of `authenticate` before serving the request. A `null` return yields a 401 on all of them. The function is `getUser`, defined in `src/bot.ts`.